**We've run several software rollouts and usually grant full permissions on day one. Should Claude Enterprise connectors get read and write together at launch?**

The common pattern is to sequence them. Connectors, which link Claude to applications such as a ticket tracker or wiki, start with read access so Claude can see the system. Write access, which lets Claude change the system, comes later.

Two things typically happen before write is granted. A workflow has demonstrated that it needs Claude writing into the system, and the risk owner, the person your organization named to own data risk, has signed off on the grant. Until both have happened, the group works with read access.